**Lab notebook: a day of single-change measurements**

*Illustrative notes from a measured latency search, in which speed changes to a Claude API workload are judged on an eval against the baseline, the current setup. Each entry has to close with one status ("kept", "can't tell" or "dropped") and a reason that fits on one line.*

**Change P.** The wait on our chosen metric fell by more than the noise. A shorter chosen wait is all an ordinary change has to show. *Kept: faster on the chosen metric, no cost in quality or money.*

**Change Q.** This one is a limit, so a shorter wait is not the test. What counts is whether quality held, and I record how many tasks it ended and the new worst case. Quality held. *Kept: quality intact; tasks ended and worst case noted.*

**Change R.** The seconds moved, but inside the noise. The point estimate leans faster, which is the condition for staying in play. *Can't tell: favorable estimate, within noise.* With an unfavorable estimate it would have left play.

**Change S.** We hold a limit on a second wait, tracked beside the chosen one, and S broke it by more than the noise. *Dropped: fails the second-wait limit.* Failing the quality bar by more than the noise, or measurably worsening its own target, would have ended the same way.

**Change T.** Sized from logs only, so I have seconds and no quality reading. The same gap would remain had I timed one request. *Kept: logs show a shorter chosen wait.* T still owes the eval one appearance. Log-sized changes aren't crossed into the combinations of changes, so that appearance comes in the later passes that remove each kept change once and add those left out.